A query parameter, body field or header that has no named argument in an Anthropic PHP SDK method can still travel with the request, whatever the endpoint. Use the API's own spelling for the key: `max_tokens`, not the `maxTokens` form of the PHP argument. Then place it in the matching array, `extraQueryParams`, `extraBodyParams` or `extraHeaders`, inside `RequestOptions::with()`, and pass the result as `requestOptions`.

```php
use Anthropic\RequestOptions;

$options = RequestOptions::with(
    extraQueryParams: ['my_query_parameter' => 'value'],
    extraBodyParams: ['my_body_parameter' => 'value'],
    extraHeaders: ['my-header' => 'value'],
);

$message = $client->messages->create(
    maxTokens: 1024,
    messages: [['role' => 'user', 'content' => 'Hello, Claude']],
    model: 'claude-opus-5-6',
    requestOptions: $options,
);
```